# Questions and answers: Commonwealth Bank of Australia and Claude

**What is Commonwealth Bank of Australia doing with Claude?**
Anthropic's guide "Claude for the financial industry" reports that the bank is building its AI transformation on Claude. The guide presents this as continuing work.

**Where is the bank starting?**
Two areas have the early focus, according to Anthropic: fraud prevention and customer service enhancement.

**How does the bank describe its relationship with Anthropic?**
Rodrigo Castillo, the bank's Chief Technology Officer, said, "Our strategic partnership with Anthropic is foundational to our success and our strategy to become a global leader in AI innovation in banking."

**Which qualities did Castillo single out?**
He named a combination of two things, Claude's advanced capabilities and Anthropic's commitment to safety. Castillo said these are central to the bank's purpose of harnessing AI responsibly as it drives for transformation in critical areas, and he gave fraud prevention and customer service enhancement as examples of those areas. This is the Chief Technology Officer's own assessment.

**Is this limited to banking?**
No. Anthropic's position in the guide is that Claude is changing how financial services teams work over a range that runs from investment banking to wealth management to insurance. Commonwealth Bank of Australia is one of several firms offered as examples.

**What do adopting firms report in general?**
The guide says that firms bringing AI into their workloads, in either the front office or the back office, are reporting meaningful shifts in two respects. One is how analysts and specialists spend their hours, and the other is how efficiently work gets done.